**Where the browser page and user code come from**

During device-code sign-in to a bootstrap server (the HTTPS endpoint that returns configuration), Claude Desktop opens a verification page in the browser and shows a short code such as `ABCD-EFGH`. That page must live on the same origin as `bootstrapUrl`: an upstream identity provider's URL cannot be handed back directly, and any federation happens behind the server's own pages. The rule covers `verification_uri` and `verification_uri_complete` alike. Those two values arrive together with `device_code`, `user_code`, `interval` and `expires_in` in the response to a `POST` sent to `device_authorization_endpoint`.